While adding interim reports to a data migration agent, an engineer wrote a check that treats any result with `status: "running"` as a progress update. Now the code also classifies the first answer to each new call as an update.

With async tools on the Messages API, an application answers a slow call immediately with a running `tool_result` and sends further results for the same call later. The first running result and a progress update both carry `"running"`, so the `status` field can't separate them.

The code that adds results to `messages` therefore needs another way to tell the two apart. In Anthropic's reference Python loop, that code is `add_results`. The distinction matters there because `add_results` may skip a progress update, in which case the loop keeps the update's output and sends no request.